**Recognizing a successful registration response**

After a script registers an Amazon S3 bucket for customer-owned storage in the Enterprise Frontier Safeguards (EFS) beta, what should it expect back from the Admin API? The reply echoes the `display_name` and `provider_config` that were sent, and it adds an `id` along with two timestamps, `created_at` and `updated_at`. No setup template version is present yet, so `setup_template_version` is `null`. The object's `type` reads `external_storage`, and its state is reported under `status` as `{"type": "pending_configuration"}`.